**Does passing the token to the SDK constructor beat an API key in the environment?**

*Our worker might have `ANTHROPIC_API_KEY` set. If I give the Anthropic SDK client a Linked billing customer's OAuth token directly when I create it, what gets sent?*

Only the token gets sent. An Anthropic SDK client that receives the customer's access token as its authentication token at build time uses that token alone, even with `ANTHROPIC_API_KEY` present in the process. The request can then bill only that linked customer.

The result differs when the SDK reads the token from the `ANTHROPIC_AUTH_TOKEN` environment variable: that client sends the API key in place of the token, as does the `ant` CLI. Unsetting `ANTHROPIC_API_KEY` remains the recommended setup wherever a customer's token is used. Linked billing belongs to Claude Platform OAuth, a beta whose behavior can change.